**Q: How does the orchestrator in Anthropic's multi-platform example decide which specialist gets a request?**

In Anthropic's January 23, 2026 article "Building multi-agent systems: When and how to use them," a `CRMAgent` and a `MarketingAgent` each have their own system prompt and 8-10 domain-specific tools. The `OrchestratorAgent` runs on `claude-sonnet-5-5`. Its system prompt lists what each specialist covers, and it routes through three delegation tools.

```python
class OrchestratorAgent:
    """Routes requests to specialized agents"""
    def execute(self, user_request: str):
        response = client.messages.create(
            model="claude-sonnet-5-5",
            max_tokens=1024,
            system="""You coordinate platform integrations. Route requests to the appropriate specialist:
- CRM: Contact records, opportunities, accounts, sales pipeline
- Marketing: Campaigns, lead nurturing, email sequences, scoring
- Messaging: Notifications, alerts, team communication""",
            messages=[
                {"role": "user", "content": user_request}
            ],
            tools=[delegate_to_crm, delegate_to_marketing, delegate_to_messaging]
        )
        return response
```